# Reply to a ticket: "Can our AKS cluster use `closed` mode?"

Hello,

You asked whether self-hosted Claude Managed Agents on your Azure Kubernetes Service (AKS) cluster can use `closed`, the egress mode that blocks sandboxes from the internet. Your `cma-values.yaml` has `platform: aks` and `aks.networkPolicy` set to `azure`.

With that engine, the answer is no. Of the three engines (`cilium`, `calico`, and `azure`), only `cilium` supports `closed` and `gateway`, so keep `egress.mode: publicInternet` on this cluster.

A `cilium` cluster needs two more things: the extra setup in the release archive's documentation, and LocalDNS disabled. LocalDNS is a per-node DNS proxy that AKS might enable by itself, and in these two modes a sandbox that reaches it won't start. Disable it in each pool that can run sandboxes or the egress gateway. Save Microsoft's LocalDNS configuration template as `localdns.json`, change the top-level `mode` to `Disabled`, and add `--localdns-config ./localdns.json` to `az aks nodepool add` for new pools. An existing pool where the archive's test finds LocalDNS on takes the flag in `az aks nodepool update`. That reimages the nodes and stops running commands, though `/workspace` files are kept.

The usual AKS requirements still apply:

* a Pod Sandboxing node pool labeled `cma.anthropic.com/sandbox-node=true` and tainted `cma.anthropic.com/sandbox-node=true:NoSchedule`
* the upstream Agent Sandbox controller with its extensions
* a network plugin that enforces NetworkPolicy
* a test of the chart before agents do real work

You also mentioned `runc`. It's an option where nodes can't run gVisor or Kata, but sandboxes then share the node's kernel and are isolated less.

Platform team